**Q: I know the credential normally decides the workspace in Anthropic's Terraform provider. My API key isn't tied to any workspace, though. What decides it then?**

Your case is the exception. On the Claude API, starting with version 0.2.0 of the `anthropics/anthropic` provider (beta), an API key that isn't scoped to a workspace acts in the workspace named by the provider block's `workspace_id`:

```hcl
variable "organization_id" {
  type = string
}

variable "workspace_id" {
  type = string
}

provider "anthropic" {
  organization_id = var.organization_id
  workspace_id    = var.workspace_id
}
```

Three conditions must hold: the provider is 0.2.0 or later, the key has no workspace scope, and it isn't an Admin API key. Outside this exception, the credential chooses the workspace and the provider stops if `workspace_id` differs from it.